No account is exempt when an application edits conversation history on Claude Mythos 5.2, Claude Fable 5.2, Claude Sonnet 5.6 or Claude Opus 5.6: on these four models the rule is enforced for all accounts. A team adopting one of them should plan for it, whichever account it uses. The rule is the history-editing enforcement associated with thinking block binding, whose beta controls are `thinking.block_binding` and `input_transformations`.